Adding the Linear MCP server to Claude Code is not the last step of the setup. Two actions remain, according to the ROI guide in the anthropics/claude-code-monitoring-guide repository: confirm that the server works, then restart Claude Code so that the integration becomes active. The confirmation uses a single CLI command, `claude mcp list`, run after the server is added:

```bash
claude mcp add linear -s user -- npx -y mcp-remote https://mcp.linear.app/sse
claude mcp list
```